# Decision Guide: Choosing an Amass Core for a Research Question

The listing for the Amass Connector, a life sciences connector for Claude, names several research and discovery workflows that it can power: scientific literature reviews, drug and target discovery, clinical trial landscape analysis, and gene, target and biomarker exploration. Its data is split into collections called "Cores," and matching a question to a Core's contents suggests where to begin. The figures are the listing's.

**If the question is what has been published or presented,** look at BioMedCore. It contains 43M+ records of two kinds: peer-reviewed publications from PubMed/PMC, and conference abstracts from society meetings. That content fits a literature review.

**If the question is which trials exist,** look at TrialCore. Its 1.2M+ clinical trials are drawn from ClinicalTrials.gov and from international registries, among them ChiCTR, CTRI, EU-CTR, JPRN and IRCT. Trials are linked to drugs, diseases, publications and regulatory outcomes, which bears on a trial landscape analysis.

**If the question is about a gene or target,** look at GeneCore. It covers 42K+ human genes with target intelligence, druggability, clinical evidence, tractability, DepMap essentiality and safety liabilities, plus cross-links to drugs, trials and publications.

**If the question spans several kinds of record,** consider how Amass describes the connector as a whole. Rather than having Claude search individual databases, Amass says, it supplies a unified biomedical knowledge layer with entities linked across sources. The benefits Amass claims for this design are richer retrieval, evidence synthesis and scientific reasoning with full source attribution.